The `allowed_hosts` array is a shared list in a Claude Managed Agents environment with `limited` networking (deny-by-default). The web tools `web_search` and `web_fetch`, which run on Anthropic's servers, are limited to the hosts it matches, and the sandbox, meaning the session's container, may reach those hosts as well. An entry such as `wiki.example.com`, added only so that `web_fetch` can read pages there, therefore also makes `wiki.example.com` reachable from inside the sandbox.